Consider an Agent Skill on Claude Platform that checks for overlapping bounding boxes on every form it handles. Claude could write that check on the spot each time, but that ability is no argument for skipping a packaged version. A finished `validate_boxes.py` ensures consistency from use to use, is more dependable than freshly generated code, removes the wait for code generation, and spares tokens since its code does not have to be in context. Pre-made code bundled for these reasons is called a utility script.